How long a Claude model stays available depends on who operates the platform. Amazon Bedrock and Claude Models on Google Cloud (Google managed) decide their own lifecycle dates. Where Anthropic is the operator, the earliest possible end is October 7, 2027 for Claude Haiku 5.5, November 9, 2027 for Claude Fable 5.2, and December 21, 2027 for both Claude Sonnet 5.6 and Claude Opus 5.6. These "not sooner than" dates are Anthropic's retirement commitment.